Marta runs platform operations for a logistics company. An automated deployment job acts under its own non-human identity in her Anthropic organization, and she wants to know which workspaces that identity belongs to. So far she has kept the answer in a spreadsheet that drifts out of date.

The Claude API has an endpoint for this question: List Workspaces For Service Account. It lists the workspaces a service account is a member of. The call is `GET /v1/organizations/service_accounts/{service_account_id}/workspaces`, and the path parameter `service_account_id` is a string holding the ID of the service account.

```bash
curl https://api.anthropic.com/v1/organizations/service_accounts/$SERVICE_ACCOUNT_ID/workspaces \
    -H 'anthropic-version: 2026-10-21' \
    -H "Authorization: Bearer $ANTHROPIC_API_KEY"
```

The bearer value must be an OAuth access token with the `org:admin` scope, because Admin API keys are not accepted here. Marta gets memberships back only while the service account is active.